A seed-breeding company keeps a hand-edited table that maps each researcher to the things they may do in Claude, and its developer wants that table gone. Browsing the Admin API for Claude Enterprise (claude.ai), she notices `rbac` in paths such as `/v1/organizations/rbac_groups` and in scopes such as `read:rbac_groups`.

Those letters stand for role-based access control, which replaces her table with a chain. A custom role grants permissions, a group has custom roles attached, and members are placed in groups. A researcher whose organization role is `managed` gets permissions from the custom roles attached to their groups.

The API can create groups and add members to them. Custom roles and their attachment to groups are managed in claude.ai organization settings, and the API can only read them. The group and custom-role endpoints are not available to Claude Console organizations.